The final-block strategy for Claude prompt caching puts the only `cache_control` breakpoint on the last block of each request in a growing conversation. It keeps producing hits on one condition: every turn must add fewer than 20 blocks. Consider an entry written at block 15, followed by a request whose sole breakpoint is block 35. The system checks 20 positions, blocks 35 through 16. Block 15 lies one position beyond that window, and the request gets no cache hit.